Remote settings, whether they arrive from claude.ai or a Claude apps gateway, cannot supply every login value to Claude Code. Where an MDM policy or `managed-settings.json` file is deployed, the gateway sign-in does not draw on remotely delivered values, so the gateway login keys have to be in the policy or file. One more key has its remote value ignored in the same situation: `allowedAdminConsoleOrgUUIDs`.